**Moving from Claude Opus 5.5 to Claude Fable 5.2. Our MCP connector's tool list shifts between requests and has never caused trouble. Safe to assume that continues?**

No, that behavior differs by model. Preserved thinking keeps replayed `thinking` blocks valid only while the earlier conversation is unedited. With the MCP connector, a tool list that changes between requests counts as an edit for Claude Fable 5.2 thinking blocks. It does not count as one for Claude Fable 5.1 or Claude Opus 5.5 blocks, which explains your clean record so far.

Test the integration on Claude Fable 5.2 before migrating, or pin the MCP server's tool list where pinning is supported. That advice applies to any model with preserved thinking, including the two for which a changing list is not an edit.